**Finished background calls survive context editing**

Long after a test run has reported its outcome, its call and every result remain in the prompt if the call was async, meaning first answered with `status: "running"` on the Claude Messages API. Context editing is supported there, but it clears only ordinary tool results. The prompt can therefore stay over the default `input_tokens` trigger, so one more ordinary result clears one older result and invalidates the prompt cache, again and again. The edit behaving this way is `clear_tool_uses_20250919`. Bigger, batched clears come from setting `clear_at_least`.